`budget-impact` is a custom slash command in the chief of staff agent, one of the Claude Agent SDK recipes in the anthropics/claude-cookbooks repository. It lives in the file `claude_agent_sdk/chief_of_staff_agent/.claude/commands/budget-impact.md`, a Markdown file that opens with front matter naming and describing the command:

```
---
name: budget-impact
description: Analyze the financial impact of a decision on budget, burn rate, and runway
---
```